**Which errors should I handle when archiving a tunnel via the Admin API?**

Handle the general HTTP errors that any Claude API method can return, plus one code specific to this call. The Archive Tunnel endpoint for MCP tunnels, `POST /v1/organizations/tunnels/{tunnel_id}/archive` (beta, and deprecated in favor of `/v1/tunnels` on the Claude API), can respond with HTTP status 403 and the code `sandbox_egress_restricted`.

You find that code in the response body at `error.details.error_code`. When a 403 arrives, read that field and compare it with `sandbox_egress_restricted` to see whether you have hit this particular error.